**The kept `mcp-tunnel/` directory is the renewal workspace**

The `mcp-tunnel/` directory saved after a manual Helm install holds the files for renewing a Claude Platform MCP tunnel's server certificate (research preview). Without programmatic access no CronJob exists, so run this inside it, using the existing CA and never a regenerated one:

```bash
export TUNNEL_DOMAIN=YOUR_TUNNEL_DOMAIN_HERE
openssl req -new -key data/tls.key -out /tmp/server.csr \
  -subj "/CN=${TUNNEL_DOMAIN}"
openssl x509 -req -in /tmp/server.csr \
  -CA data/ca.crt -CAkey data/ca.key -CAcreateserial \
  -out data/tls.crt -days 90 -extfile data/tls.ext

kubectl -n mcp-tunnel create secret generic mcp-tunnel-cert \
  --from-file=tls.crt=data/tls.crt --from-file=tls.key=data/tls.key \
  --dry-run=client -o yaml | kubectl apply -f -
```